Quick filters and categories are the browsing tools on Claude's unified Plugins page. The quick filters cut the list down to skills or to connectors, and every card shows which type it is. Categories group plugins by topic, department, industry, or everyday life. Opening a plugin or a connector leads to the same detail page layout. These tools come with the Plugins page, which Free, Pro, Max, and Ultra plans have now; Team plans start getting it November 30, 2026, and Enterprise plans afterward.